**Worked example: reading Gumroad's 300% shipping figure**

Anthropic's case study on Gumroad, an e-commerce platform for digital creators that adopted Claude 3.5 Sonnet for coding, quotes CEO Sahil Lavingia saying the team increased its shipping pace by 300%, "shipping 4 commits in the time it took to ship 1." A commit is a recorded code change.

**Step 1: Check the arithmetic.** Take a baseline of 1 commit in some period. A 300% increase adds three times the baseline, so 1 + 3 = 4. Lavingia's percentage and his four-to-one ratio describe the same gain.

**Step 2: See what the support team shipped.** The case study lists six developments led by Gumroad's customer support team, each with a stated benefit:
1. Keyboard shortcuts for replying to tickets streamline response times.
2. Sorting based on creator earnings "will improve user experience."
3. Removing assigned tickets from the "all" queue enhances workflow efficiency.
4. Support ticket analytics provide valuable insights.
5. Holistic help documentation updates offer comprehensive user guidance.
6. Improved purchase lookup allows quicker issue resolution.

**Step 3: Note what a commit count leaves out.** The case study also reports higher job satisfaction at Gumroad, which it ties to team members widening their skills and contributing more directly to product development.

**Step 4: Separate results from forecasts.** Lavingia's broader claim is a prediction: that AI will not leave artists, writers, and engineers "unemployed," and that they will be "promoted to directors, editors, and product managers."